**Q: How do I read the SDK version and export logs in the Zoom Video SDK for Linux? And what's `IVideoSDKVector`?**

A: `IZoomVideoSDK`, the SDK's main C++ interface, has three utility methods. `getSDKVersion()` and `exportLog()` both return `const zchar_t*`, while `cleanAllExportedLogs()` returns a `ZoomVideoSDKErrors` value:

```cpp
virtual const zchar_t* getSDKVersion() = 0;
virtual const zchar_t* exportLog() = 0;
virtual ZoomVideoSDKErrors cleanAllExportedLogs() = 0;
```

`IVideoSDKVector` is a separate utility class: the SDK's vector collection. It appears in callbacks of `IZoomVideoSDKDelegate`, the SDK's event callback class, where `onUserJoin` receives its user list as an `IVideoSDKVector<IZoomVideoSDKUser*>*`.